**GitHub CI for anthropic-sdk-ruby**

GitHub CI for the anthropics/anthropic-sdk-ruby repository, which holds the Anthropic SDK for Ruby, uses different Ruby versions for different jobs. According to the repository's CONTRIBUTING.md, it tests on the newest Ruby 3.2 release, lints on Ruby 3.4 and checks formatting on Ruby 3.4.9. The SDK's README lists Ruby 3.2.0+ as its requirement.